**Q: Auto and Skip in Claude in Chrome both run without nagging me, so they seem about the same. And if Auto is the safe one, can I leave it alone to send emails for me?**

They differ in one important way. "Automatically approve" (Auto) gives you the speed of uninterrupted work, but every action still gets reviewed before it happens. "Skip all approvals" (Skip) lacks that layer, since nothing checks its actions automatically. Anthropic tested the safety check extensively before release, including with outside security experts who tried to sneak dangerous actions past it.

Leaving it unattended for email is not advisable, though. No defense is perfect, and no mode replaces your judgment. For work with real consequences, such as money, messages sent as you, or important files, stay close and review what Claude does, or consider switching to "Manually approve."